The preferred browser in Claude Cowork is the default chosen in Claude Desktop under Settings > Cowork, either the built-in browser or the Claude in Chrome extension. If it isn't available when a web task needs it, Claude tells the user and continues with the other browser. The handling differs when the user has asked for a specific browser by name. If that named browser isn't available, Claude tells the user and asks before using the other one.